**Blocked** is the skill scanning result in Claude Desktop on third-party (3P) for a skill or plugin version that failed its scan. Skill scanning looks for signs of malicious content, such as hidden code execution or data exfiltration. The user can't use the blocked version. The user can correct the skill or plugin and upload it again, and that upload starts a new scan.